`/commercial-legal:review` is a command in the commercial-legal plugin of Anthropic's claude-for-legal repository, and it covers two jobs. The first is reviewing a vendor MSA (master services agreement) against the team's playbook, meaning its recorded contract positions: it flags deviations, proposes redlines and routes the matter to the right approver. The second is triaging an inbound NDA to GREEN / YELLOW / RED, so that lawyer time goes only to the NDAs that need it. Like every output of the plugin, the result is a draft for attorney review.